Felipe's on-call phone buzzes whenever the overnight check of a zipped plugin collection fails outright, and often a rerun passes. He wants the job to retry on its own when that makes sense.

The report from Validate Plugin Marketplace Archive, a Plugins API endpoint, carries `manifest_error_code` when nothing could be validated. These values mean he should try the same request again later:

- `marketplace_host_rate_limited`
- `marketplace_host_server_error`
- `marketplace_host_timeout`
- `marketplace_host_unreachable`
- `marketplace_repo_access_denied`
- `marketplace_validate_deadline_exceeded`
- `marketplace_validate_network_error`

Any other code usually points to something to fix, which `manifest_error` describes, and more codes may be added. Retrying may not clear `marketplace_validate_deadline_exceeded`: it can recur when plugin sources outside the marketplace are too many or too large.

The Plugins API is for Claude Enterprise organizations only, not Claude Platform (Claude Console) organizations or those with HIPAA readiness enabled.